**We run one org on Claude Console and another on Claude Enterprise. I assume I need two different reporting APIs to get token spend for each, right?**

No, one API covers both. Anthropic's Usage and Cost Analytics API, which is in beta, reports token usage and cost for Claude Console organizations and Claude Enterprise organizations through the same endpoints. The calls you write to pull usage and cost for your Console organization go to the same endpoints you would use for your Enterprise organization. One difference remains in what you can slice by: filtering and grouping by API key works for Claude Console only. Anthropic announced the beta on October 29, 2026.